**An automated dependency bump arrives mid-season**

A ski resort's Java booking service pages through files stored for Claude by reading `has_more` and `last_id` from objects that `client.beta().files()` returns. A bot proposes upgrading the Anthropic SDK, and nobody has time to rewrite the paging this month.

The release number decides the answer. Before Java SDK 2.59.0, the types in the beta Files API namespace match the shapes that the `files-api-2025-04-14` header returns, including the list shape `{ data, has_more, first_id, last_id }`. From 2.59.0 the namespace returns the stable shapes, where a list is `{ data, next_page }`.

Code that depends on the older types should stay on a release before 2.59.0 until it migrates off them. Each SDK has its own cutoff, such as Python 1.2.0 and TypeScript 0.122.0. Waiting is safe, because requests that send the old header keep working.